The SAP HANA CLI plugin for Claude Code has a security category among its eight groups of key capabilities. Its security tools cover user and role management, privilege analysis, and audit logs for SAP HANA databases. The plugin's Claude marketplace listing offers a matching example request that a user can put to Claude: "List all user privileges and run a security audit".